Sensitivity label blocking in Claude for Outlook covers received email and drafts that have a Microsoft Purview label the organization chose to block. Calendar items are outside its scope: meetings and events are not checked for labels. The setting is available on Enterprise plans, and it applies when a member signs in with an account in the Claude organization. An admin who blocks a label should not expect the block to reach the calendar.